# Record keeping: tracing a Managed Agents job back to its owner and opening events

A team running many jobs on Claude Managed Agents wants to answer two questions later: whose agent ran a job, and what it was told at the start. The platform offers a place for each answer.

**Ownership goes on the agent.** Two optional fields of `agents.create()` hold annotations. `description` takes free text of up to 2048 characters, enough for a summary of the agent's purpose. `metadata` takes arbitrary key-value pairs, with three limits: 16 pairs, 64 characters in a key and 512 characters in a value. Entries such as `team: payments` or `oncall: build-tools` fit easily. A long changelog does not fit in one value.

**Opening instructions are in the session's events.** When a job starts by passing `initial_events` to the session create call, those events become ordinary session events. The effect matches posting them to the send-events endpoint right after creation, under the same content rules for each event. Before the create response returns, every event has been validated, assigned an ID by the server and persisted, in the order of the list.

The response itself leaves them out, so a job table cannot copy event IDs from it. A second call retrieves them:

```
sessions.events.list(session.id)
```

Since persistence completes ahead of the response, this call can follow creation directly and will find the seeded events along with their server-assigned IDs.

**Resulting row.** For each job the team stores the agent ID, the session ID and the IDs of the seeded events. The owner is then found through the agent's `metadata`, and the opening instructions through the session's event list.